**When sign-in honestly takes more than a minute**

Nadia's AWS access goes through `aws-vault`, a wrapper that runs single sign-on with a multi-factor step. She races to approve the prompt on her phone, and Claude Code often gives up first with `AWS default-chain credential resolve timed out`.

Claude Code allows the AWS default credential provider chain 60 seconds to produce credentials. `CLAUDE_CODE_AWS_CHAIN_RESOLVE_TIMEOUT_MS` raises that limit, and its value is in milliseconds. For two minutes, Nadia sets:

```bash
export CLAUDE_CODE_AWS_CHAIN_RESOLVE_TIMEOUT_MS=120000
```

The setting fits cases like hers, where the chain runs an interactive sign-in that legitimately needs longer, such as SSO with MFA through a wrapper. It is not the fix for a `credential_process` command waiting on input it can't receive. To check for a hanging profile, she can run `aws sts get-caller-identity` in the same shell with the same `AWS_PROFILE`.